**Q: ID-JAG request in MCP Enterprise-Managed Authorization: which endpoint, what token type, what audience?**

The MCP client sends it to the enterprise identity provider's (IdP's) token endpoint, as a Token Exchange request defined in RFC 8693. An ID-JAG is an Identity Assertion JWT Authorization Grant, so you name that as the token you want:

```
requested_token_type: urn:ietf:params:oauth:token-type:id-jag
```

Set `audience` to the issuer identifier of the MCP Authorization Server, the server that will later accept the ID-JAG and return an access token. The MCP Server's own resource identifier belongs in a different parameter, the optional `resource`. The request also carries the Identity Assertion saved at login, in `subject_token` and `subject_token_type`.